**My utility reads the clipboard and talks to local processes. I've heard remote connectors are the default for Claude, so should I go that way anyway?**

Not for this tool. Remote connectors, which reach tools through the web, are the default, but a tool that needs OS-level access belongs in a desktop extension. OS-level access covers the filesystem, the clipboard and local processes, and your utility uses two of the three. A desktop extension is also the answer when a tool has no cloud version for Claude to connect to. The extension runs locally, and you can use it in Claude Desktop and Claude Code but not on web or mobile.